A sales analyst asks Claude in Slack about a competitor's pricing, and Claude quotes a passage from the competitor's site. When she asks it to open that same page and download it, the request is blocked. She reports this as a bug.

Both results are normal for Claude Tag, Claude working in Slack on Team and Enterprise plans, because they take different paths. Web search runs on Anthropic's servers, outside the layers that govern network requests. Opening the page is a request from the thread's sandbox, and in an Anthropic-hosted environment it crosses Agent Proxy, the network boundary, which blocks anything that matches no connection rule, domain entry or environment setting. Claude Tag can therefore quote a page it can't open. To allow direct access, add a domain entry for that host to an access bundle, or pin a more permissive organization-shared environment.